**Q: Which cloud-based ways of using Claude let me ask Anthropic for zero retention, and do I get it by default?**

Claude Platform on AWS and Claude Models on Google Cloud (Anthropic managed) both offer zero data retention (ZDR), and on both it is available on request, so you have to ask for it. For Claude Platform on AWS, contact your Anthropic account representative to enable it.

Anthropic is the data processor on these two platforms, and each follows the same data retention policy as the first-party Claude API. Amazon Bedrock and Claude Models on Google Cloud (Google managed) work differently: the cloud provider is the data processor there, and its own policies describe the equivalent controls.